Upgrading a Foundry application from Claude Haiku 4.5 to Claude Opus 4.5 while keeping its thinking token budget depends on the hosting option. Both models have available status on Microsoft Foundry hosted on Anthropic. Only Claude Haiku 4.5 appears for Microsoft Foundry hosted on Azure, so Claude Opus 4.5 has no listing for the budget there. The budget comes from extended thinking, the legacy Messages API feature set with `budget_tokens`, whose recommended alternative is adaptive thinking.